Lena's property-management agent checks the same record for each building in a portfolio. Users watch a spinner while requests pass through the model in sequence, each round trip adding delay.

Programmatic tool calling (PTC) in the Claude API fits this pattern. Claude writes code that calls tools from the code execution environment, and that code can launch many calls in parallel. In the Claude Cookbook's Python example of November 24, 2025, `claude-sonnet-4-6` built one `get_expenses` call per team member and ran them together:

```python
expense_tasks = [
    get_expenses({'employee_id': member['id'], 'quarter': 'Q3'})
    for member in team_members
]
expenses_results = await asyncio.gather(*expense_tasks)
```

To enable it, Lena sets `allowed_callers` to `["code_execution_20250825"]` on her lookup tool, adds the tool `{"type": "code_execution_20250825", "name": "code_execution"}`, and calls `client.beta.messages.create` with the beta `advanced-tool-use-2025-11-20`. She opts in only tools that are safe for programmatic or repeated execution, and her client still runs each requested call.